`zoomSdk.config(options)` is the initialization method of the Zoom Apps SDK (`@zoom/appssdk`), and it must be called first. It initializes the SDK and declares the app's capabilities through a `capabilities` array of API names, passed along with a `version` string. The response holds three fields: `runningContext`, `clientVersion` and `unsupportedApis`. In the example, the `...` stands for further capability names.

```javascript
const configResponse = await zoomSdk.config({
  capabilities: ['getMeetingContext', 'shareApp', ...],
  version: '0.16'
});
// Returns: { runningContext, clientVersion, unsupportedApis }
```